**The help center bot in the Citations notebook**

The Claude Cookbook's Citations notebook builds a support bot for PetWorld, a made-up company, with the Anthropic Python SDK and `claude-sonnet-5-5`. Each help center article becomes a `document` block with citations enabled, collected in a list named `documents`. That list is the content of one user message, and the question follows in the next. The system prompt below is shortened to its first sentence.

```python
MODEL = "claude-sonnet-5-5"
response = client.messages.create(
    model=MODEL,
    max_tokens=2048,
    system="You are a customer support bot working for PetWorld.",
    messages=[
        {"role": "user", "content": documents},
        {
            "role": "user",
            "content": [{"type": "text", "text": f"Here is the user's question: {QUESTION}"}],
        },
    ],
)
```